A developer at a small publisher wrote a helper that guesses a document's format by checking whether its text starts with a curly brace. The documents come from a Model Context Protocol (MCP) server, and the guess sometimes goes wrong.

The guessing isn't needed, because the documents are MCP resources (information that a server exposes for direct use in prompts) and the read response already describes them. It includes three things: the actual content, as text or data; a MIME type that tells the client how to parse the content; and other metadata about the resource. In a Python MCP client he takes `resource = result.contents[0]` from the result of the read, then checks `resource.mimeType` and parses `resource.text` as JSON when the value is `application/json`.